Putting a rule id like `RULE-017` into a test, or dropping a skip marker, is not proof that a business rule holds. Proof comes from a test that pins the rule and actually runs and passes. So when a P0 business rule is named by no test, or is "named, not run" (mentioned only by a skipped, pending or failing test), the fix is to write or enable that test, keep its result file, and repeat the verification. That is the next step prescribed by `/code-modernization:modernize-verify` in the Code Modernization plugin for Claude Code.